**Getting a connection or an inspected request**

Fetching a connection and fetching a traffic inspector request are the two retrieval actions that carry the `gw_get_` prefix in one Claude marketplace plugin's tool list. The exact tool names are:

```
gw_get_connection
gw_get_traffic_inspector_request
```

Both tools come with the ngrok plugin, which can be added to Claude from its page in the marketplace on claude.com.